Code with Claude London was an Anthropic event held in London on May 19, 2026. After the event ended, 24 recordings of its talks were made available to watch. The recordings were organized by track, so a viewer could pick a track and watch the talks that belonged to it.